Using a model that normally requires data retention, known as a Covered Model, under Legacy zero data retention (Legacy ZDR) calls for a data retention exemption. No separate form is needed: an organization that already holds Legacy ZDR has the exemption covered by a single application, the one that on Claude Platform also covers Enterprise Data Controls. That application is the one for Enterprise Frontier Safeguards (EFS), which is in beta.